Recipe translation is the job of an agent at a cooking site, built on Claude Managed Agents (beta, header `managed-agents-2026-04-01`). The agent wrote a helper script that asks Claude to check each translation, but the script cannot connect from the locked-down cloud sandbox.

In an environment with `limited` networking, sandbox code reaches the Claude API only when `allowed_hosts` lets it through to `api.anthropic.com`. The entry is a bare hostname, with no scheme, port or path:

```json
{
  "type": "limited",
  "allowed_hosts": ["api.anthropic.com"]
}
```

A working connection does not mean every request succeeds. The API turns away some calls from a `limited` sandbox, based on what the call does and which organization owns its key. It turns away fewer of them before December 14, 2026, so a call accepted earlier is not proof that it will keep working. Separately, the agent should never be handed a Claude API key or access token.